**Turning the async tool loop tutorial into a real back-and-forth chat. Where does the user's text go?**

After the results, in a `user` message that the results helper builds. The Python tutorial program (Claude Messages API, `claude-opus-5-6`) sends a single user message, at the start. Its `add_results` helper expects the last message to hold only results and rebuilds that message on this assumption. For more messages, store the user's text apart from the results and let the helper assemble every `user` message, results first and text second. Also stop waiting as soon as the user writes. That applies in two places: during a hold, when a `wait` call is left unanswered, and after Claude ends its turn with a call running.